Risk detection flags risky agent sessions in self-hosted Claude Managed Agents, but some server setups can't use it. It isn't available when the server relies on your own authorization service, when it's set up for several tenants, or when it's set to reject calls that carry no workspace. One more setup fails less visibly. With `inference.provider` set to `gateway`, you still see the **Risk detection** page, but each check (a review of sessions) fails immediately. Confirm that none of these four setups applies before you depend on the feature.